# The marketplace default installation setting

In a Claude Enterprise organization, an installation setting controls who can use an organization-owned plugin. A plugin can carry its own organization-wide setting, or it can inherit one from the marketplace that contains it. The inherited value lives on the marketplace as `default_installation_preference`. The Plugins API exposes it to callers with an Enterprise Admin API key; the API is unavailable to Claude Console organizations and to organizations with HIPAA readiness enabled.

**Inheritance.** A plugin with no organization-wide setting of its own reports the marketplace default in `organization_installation_preference`. The rule covers future plugins as well as current ones. It applies whether the marketplace's source is `manual` or the marketplace synchronizes from a repository. Personal marketplaces belong to members, and an attempt to set a default on one returns `403`.

**Writing the value.** The endpoint is `POST /v1/organizations/plugin_marketplaces/{marketplace_id}`, with the `write:plugins` scope. Its single updatable field, `default_installation_preference`, is mandatory, and the response is the marketplace object. In the Python SDK:

```python
import anthropic

client = anthropic.Anthropic()

marketplace = client.organization.plugin_marketplaces.update(
    "marketplace_01Lp8uM5qS1yG6tV3aW4kQ7r",
    default_installation_preference="available",
)
print(marketplace.default_installation_preference)
```

**A one-way first write.** After a marketplace has a default, it always has one: the field cannot return to `null`, which matches the behavior in claude.ai. Sending the current value again is a no-op. One state breaks that pattern. A marketplace that has never been given a default displays `not_available` while storing no setting, so the first write is a change even when the value written is `not_available`.

**What gets recorded.** However many plugins inherit the default, a change produces a single `marketplace_updated` event. No event is written for the individual plugins, and each plugin's `updated_at` stays as it was.